**Surely all the Claude SDKs treat a type-derived schema the same way? I'm porting a structured outputs feature from C# to Java and wasn't planning to recheck my constraints.**

Recheck them, because Java is different. When you pass a class to `outputConfig()`, as in `.outputConfig(ContactInfo.class)`, the Claude Java SDK derives a JSON schema and validates it locally without transforming it. Constraints that the Claude API does not support are rejected by that local validation.

The C# SDK's `Create<T>()` overload transforms the schema it derives. So do `zodOutputFormat()` in TypeScript, the beta struct-as-schema support in Go, and the `StructuredOutputModel` helper in PHP. For the Java port, limit your class to constraints that the API supports.